Getting from an open-ended idea to working software with AI assistance can pass through a written spec and then a set of design explorations before reaching a React app that runs and whose components can be verified at runtime. Anthropic lays out that product development workflow in three phases in the How We Claude Code workshop, found in the anthropics/cwc-workshops repository on GitHub.